Skills over MCP, the feature through which an MCP server delivers skills alongside its tools, is in beta in Claude and in Claude Code v2.1.331 or later. In Claude Code it works in the terminal and in the Desktop app's Code tab. When Anthropic announced the beta on November 24, 2026, it was also rolling out in the VS Code extension.